**Q: Which keys control the suggestion menu in Claude Code, and what are they called if I want to remap them?**

The suggestion menu is covered by the `Autocomplete` context in `~/.claude/keybindings.json`. A context names the part of Claude Code where a block of bindings applies, and this one is active while the autocomplete menu is open. It offers four actions:

- `autocomplete:accept` takes the suggestion and is on Tab by default.
- `autocomplete:dismiss` closes the menu and is on Escape.
- `autocomplete:previous` moves to the previous suggestion and is on Up.
- `autocomplete:next` moves to the next suggestion and is on Down.

This block adds two more keys for moving through the list:

```json
{
  "bindings": [
    {
      "context": "Autocomplete",
      "bindings": {
        "ctrl+n": "autocomplete:next",
        "ctrl+p": "autocomplete:previous"
      }
    }
  ]
}
```